**Print the viewer link without launching my default browser**

*I want to pick the browser myself when viewing a Claude Managed Agents session. Any flag for that, and can I bookmark the link?*

Add `--no-browser`. Normally `--web` both prints the session viewer's URL and opens it; with the extra flag, the browser isn't opened and you paste the URL yourself on the same machine.

```bash
ant beta:sessions connect sesn_011CZkZAtmR3yMPDzynEDxu7 --web --no-browser
```

A bookmark won't help, because the URL can be opened one time only, and that has to happen within 2 minutes of it being printed. Reloading the tab where you opened it works. To get the viewer anywhere else, run the command again for a new URL. This needs `ant` CLI version 1.32.0 or later.